**`CHUNK_CONTEXT_PROMPT`**

`CHUNK_CONTEXT_PROMPT` is the Python template that the Claude Cookbook guide "Enhancing RAG with Contextual Retrieval" (September 13, 2024) sends to Claude after the full document. It introduces the chunk, a piece of the split document, and places it in `<chunk>` tags through the `{chunk_content}` placeholder. It then requests a short context aimed at improving search retrieval and tells Claude to reply with that context alone.

```python
CHUNK_CONTEXT_PROMPT = """
Here is the chunk we want to situate within the whole document
<chunk>
{chunk_content}
</chunk>
Please give a short succinct context to situate this chunk within the overall document for the purposes of improving search retrieval of the chunk.
Answer only with the succinct context and nothing else.
"""
```